The skills you have enabled for your claude.ai account can be brought into Claude Code. In terminal sessions where you sign in with that account, the sync happens with no variable set. There is also an explicit switch that tells Claude Code to download them: the environment variable `CLAUDE_CODE_SYNC_SKILLS` with the value `1`. It depends on claude.ai authentication, and interactive sessions support it from v2.1.323 onward.

```json
{
  "env": {
    "CLAUDE_CODE_SYNC_SKILLS": "1"
  }
}
```